**Answering one question from several PDFs with two Claude models**

When an answer depends on several PDFs, the reading and the answering can go to different models. Helper models, called sub-agents, pull the relevant facts out of the files at the same time, their results are merged, and a more powerful model receives the merged text along with the question and composes the response. The Claude Cookbook demonstrates this in Python with Claude Haiku 5.5 doing the extraction and Claude Opus 5.5 doing the synthesis, using a question about how Apple's net sales changed quarter to quarter in fiscal 2023. The recipe is titled "Using Haiku as a sub-agent" and dates from March 13, 2024.